Two groups at Priyanka's company keep overwriting each other's work. The platform team and the desktop support team both set organization policy for Claude Code, and both edit the same `managed-settings.json`. Every change needs a meeting and a careful manual merge.

Claude Code 2.1.83, released March 25, 2026, added a drop-in directory named `managed-settings.d/` that sits alongside `managed-settings.json`. It let separate teams deploy independent policy fragments, meaning partial sets of managed settings, and those fragments merged alphabetically.

Priyanka can have each team place its own fragment in `managed-settings.d/` and stop sharing one file. Because the merge order is alphabetical, the teams should agree on how they name their fragments. She can run `claude --version` on a machine to confirm that it has 2.1.83 or later.